**Porting memory code between languages**

Adding, changing and reading memories in a Claude Managed Agents memory store (beta cross-session storage) requires language-specific names. To add one, call:

- Python and Ruby: `client.beta.memory_stores.memories.create()`
- TypeScript: `client.beta.memoryStores.memories.create()`
- Java: `client.beta().memoryStores().memories().create()`
- PHP: `$client->beta->memoryStores->memories->create()`
- Rust: `client.beta().memory_stores().memories().create()`
- CLI: `ant beta:memory-stores:memories create`
- C#: `client.Beta.MemoryStores.Memories.Create()`
- Go: `client.Beta.MemoryStores.Memories.New()`

For changing and reading, the first six entries swap `create` for `update` or `retrieve`. C# uses `Update()` and `Retrieve()`. Go shares `Update()` with C# but reads a memory with `Get()`.